**A cleanup job that relied on a refusal**

Tomasz maintains a nightly C# job for a publishing team that removes unused Skills from Claude Platform. The job called delete on every candidate and counted on the call failing for any Skill that still had versions, which served as his home-made safety net.

That net disappeared in version 12.44.0 (2026-08-27) of the Anthropic C# SDK. Before that release, `client.Beta.Skills.Delete()` refused while any version of the Skill existed. The release changed the method to delete the Skill together with all of its versions. Tomasz therefore needs his own check, before calling it, that the Skill and every version can go.

The return type changed too: the method returns `BetaDeletedSkill` instead of `SkillDeleteResponse`, so variables and method signatures declared with the old type need the new name.